Comparing logs from a Model Context Protocol (MCP) client and server, a QA engineer named Ingrid sees the same add-on listed on both sides. The client's entry holds data and the server's is just a pair of braces, so she starts filing a bug about missing values.

No bug exists here. The add-on is an MCP extension, an optional protocol addition, and the value under its identifier in the `extensions` capability field is its settings object. Each extension specifies the schema of its own settings object, and an empty object `{}` indicates no settings. The client's entry:

```json
"io.modelcontextprotocol/ui": {
  "mimeTypes": ["text/html;profile=mcp-app"]
}
```

The server's entry:

```json
"io.modelcontextprotocol/ui": {}
```

Both entries advertise support for the UI extension; the second simply carries no settings. To check which fields are valid, Ingrid consults the specification of that particular extension, since each one defines its own shape.